A district math coordinator worried that AI-generated quizzes might contain wrong answers that students would copy into their notebooks. ClassDojo addressed this when it picked Claude to power its teaching tools. Tom Pryor, ClassDojo's Head of Product, said in Anthropic's ClassDojo case study that the company prioritized consistency and accuracy: "We can't have hallucinations and factually wrong output—especially in areas like math, where precision is non-negotiable." A hallucination here means an AI stating something false as if it were true. According to Pryor, Claude generated materials that aligned with teaching standards and created accurate assessments that teachers could actually use. The coordinator recorded this as Pryor's account of ClassDojo's experience, and noted that accuracy was a decisive factor in ClassDojo choosing Claude over the other models it evaluated.